Before a planning meeting, a chief of staff wants a checklist of the kinds of workplace tools her company could hook up to a single search, so that she can ask each department what it uses.

The Enterprise Search plugin in anthropics/knowledge-work-plugins gives her that list. It groups its connectors into seven categories, each with a placeholder that stands for whatever tool the user connects:

- Chat: `~~chat`
- Email: `~~email`
- Cloud storage: `~~cloud storage`
- Knowledge base: `~~knowledge base`
- Project tracker: `~~project tracker`
- CRM: `~~CRM`
- Office suite: `~~office suite`

The plugin is organized by category because it describes workflows without tying them to specific products. According to its README, any combination of sources can be connected, and more connections give more complete answers. She can write the company's product beside each of the seven lines.